Claude for Outlook, the add-in that brings Claude into an Outlook inbox and calendar, can connect directly to Anthropic. On that connection, any mailbox content that Claude reads becomes part of the prompt sent to `api.anthropic.com`, and standard API retention applies to it. The add-in does not keep a server-side copy or index of the mailbox. That holds for the direct connection and also when the add-in connects through a third-party platform.